Two divisions of a media group use separate Slack workspaces and share one channel. When a producer tags Claude there, it posts a refusal message and doesn't answer. She looks through Slack for a reason and finds none.

Every workspace where Claude Tag runs is connected to a Claude organization, the account a company sets up for Claude. When a channel is shared across workspaces connected to different Claude organizations, Claude won't reply there and posts a refusal message instead. Slack doesn't show how a workspace is connected, so the refusal message itself is the signal that the producer has hit this case.

She has two ways to get her answer. She can ask in a channel that belongs to one workspace, or she can send Claude a DM.